**Sealed Safety Data storage** is the first storage setting for a workspace on the beta Enterprise Frontier Safeguards (EFS) on Claude Models on Google Cloud (Anthropic managed). Select your bucket there, then select the same bucket under **Safety Case and Transcript storage**. Leaving the second setting empty makes the save fail, and once saved it can't be cleared while the workspace is on EFS. If the Claude Console doesn't show the second setting, contact your Anthropic account team before saving. If it refuses your bucket, contact them before connecting another.